How little can a request say and still enable all of a server's tools? With the MCP connector, the beta Messages API feature that connects Claude to remote Model Context Protocol (MCP) servers, tools are on unless something turns them off, because `enabled` has a default of `true`. The entry in the request's `tools` array can therefore be this small:

```json
{"type": "mcp_toolset", "mcp_server_name": "google-calendar-mcp"}
```

Nothing more can be removed from it. The two strings that remain are the required fields of a toolset: `type`, fixed as `mcp_toolset`, and `mcp_server_name`.